`restrict` is a Claude Tag guest policy value under which Claude doesn't answer while a Slack guest is in a channel. The guest policy in general sets what Claude does when a guest is present. Editing it through the Claude Tag API (beta, Claude Enterprise only) has a side effect to plan for. On a channel, the change can end Claude's running sessions there. On a workspace, it can end running sessions in the channels that inherit the policy.